**I filled in `allowed_domains` on the fetch tool for my Claude Managed Agents job. Is that the whole setup, or is there a second list somewhere?**

There is a second list. For a Claude Managed Agents (beta) job that needs `web_search` or `web_fetch`, list the sites in two places. One is `allowed_hosts` in the environment's `limited` (deny-by-default) network policy. The other is the tool's `allowed_domains`, or you can set `blocked_domains` to shut some sites out. Both domain lists go on the tool's `configs` entry in the agent toolset.

Under `limited` networking, skipping `allowed_hosts` breaks the tools: `web_fetch` returns an error result for unmatched hosts, and `web_search` omits their results. Each host you add there is also open to the sandbox. For jobs that don't need the web, set `enabled: false` on the tools.